A travel-planning agent rebuilds every request from scratch. On a retry after a Claude refusal, it stamps the current time into the system prompt, drops tools it considers unneeded, and strips earlier thinking blocks to save space. The developer now wants those retries to stop paying for a second cache write.

Fallback credit, in beta on the Claude Messages API with the `fallback-credit-2026-07-01` header, does that: the refusal returns a token, and a retry on a permitted fallback model within 5 minutes redeems it through `fallback_credit_token`. The condition is a matching request. The prompt, the tools, and the thinking blocks must be repeated exactly as in the refused request.

All three of the agent's rebuilding habits break that rule. The fix is to store the request as it was sent and reuse those parts unchanged on the retry. A token that fails returns a 400 error by default.